Rafael's agent reads a long meeting transcript from one system, reformats it, and saves it in another. The job is slow and uses far more tokens than he expected, even though the model has little to decide along the way.

The cause is direct tool calling, where a Model Context Protocol (MCP) host lets the model invoke tools one at a time. Every invocation is a round trip: the model generates a tool call, the client executes it, and the full result flows back into the model's context. In a chain such as read, transform, write, each intermediate result passes through the model, consuming tokens and adding latency even when the model has nothing to do with that data.

Programmatic tool calling is the MCP client pattern aimed at this problem. The model writes code that calls the tools in a sandbox, and only the final result returns to it.